Going from a prompt template to a generated test case takes one Claude API call in the Claude Cookbook's Python notebook on synthetic test data. The template and any examples are wrapped in a test-generation prompt by `format_prompt_template_for_synth_evals`, placed in one user message, and passed to `CLIENT.messages.create` with `max_tokens=8000` and the model `claude-sonnet-5-5`. The text of the reply comes back as a string. The helper that bundles these steps is `get_test_data`, whose optional third parameter is `custom_planning`.

```python
planning_text = None
USER_EXAMPLES = []
result = get_test_data(prompt_template, USER_EXAMPLES, planning_text)
```